At the start of a Claude Agent SDK session, two things enter the context window through setting sources (`settingSources`). One arrives as brief summaries, with the complete material held back until invocation, and these are skill descriptions. The other is carried in each request from then on, with prompt caching applied, and this is the content of CLAUDE.md files. Separately, a small and constant amount of context is always spent on each request, and that share belongs to the system prompt.